**Q: Two scrolling actions in Claude's browser toolset seems redundant. Couldn't I route both to one function?**

Their inputs don't overlap enough for that. The browser use tool (`browser_toolset_20260801`) defines them this way:

| | `scroll` | `scroll_to` |
| --- | --- | --- |
| `target` shape | `CoordinateTarget` (a viewport position) | `RefTarget` (an element reference) |
| Other required input | `scroll_direction` | none |
| Effect | scrolls at that position | brings the element into view |

`scroll_direction` is `"up"`, `"down"`, `"left"`, or `"right"`, and `scroll` also has an optional `scroll_amount` of 1 to 10 scroll-wheel notches, defaulting to 3. `scroll_to` has no direction or amount, because the reference (a tag such as `[ref_2]` from `read_page` or `find`) identifies the destination. Both accept an optional `tab_id`.